Organizations that sign internal certificates with their own certificate authority have an extra first step in self-hosted Claude Managed Agents. The server has to be given the authority's certificate before you allow the Model Context Protocol (MCP) host and apply that allowlist change. Docker Compose installs point to it with `SSL_CERT_FILE` in `.env`, while Kubernetes installs use the ConfigMap set in `server.trustedCA.configMapName`. Save the certificate under the name `ca.pem`.